`ant auth login` is the sign-in command of the `ant` CLI, Anthropic's command-line tool for the Claude API, and it is the recommended way to authenticate during local development. An API key works as an alternative on a developer's machine. Code in CI, or on a server that has an identity provider, should use Workload Identity Federation instead of this sign-in.

```bash
ant auth login
```